An Argo CD Application can carry over, name unchanged, to the replacement for a compromised Claude Enterprise MCP tunnel. Keeping the name is safe since the old stack has been stopped. The edits for the new tunnel are made in that Application. One value is set to `false` until a first sync succeeds, after which its earlier setting and automated sync both come back. Write that earlier setting down beforehand. The value is `setup.skip`.